The Agent SDK monthly credit requires a one-time opt-in. An eligible user on a Claude Pro, Max, Team, or Enterprise plan claims it once through their Claude account, and from then on it refreshes automatically each billing cycle. The credit, available starting June 15, 2026, is a separate allowance that applies only to Claude Agent SDK usage.